**Questions advisors may have about the pre-meeting skill**

These answers describe the `pre-meeting` skill in Anthropic's Claude for Financial Advisors plugin, which prepares a document for a client review meeting.

*What do I have to provide?*
A household name and/or email address, plus the timeframe of the review: quarterly, annual or ad hoc. Leaving either out means Claude is instructed to ask for both before any other step, and quarterly is the default if you don't care which. The meeting's date and time and any topics you want covered are optional.

*Where do notes, email and the financial plan come from?*
Meeting notes are pulled from Zocks, the meeting-intelligence tool, or from the CRM. Recent correspondence comes from Gmail or Outlook, and the household's plan snapshot comes from MoneyGuide.

*How are the meeting's topics researched?*
They are researched in a connected research platform, for example Capital Group. A piece found there is read through the provider's own tools, and its `source_url` is never fetched. If no vetted provider is connected, a market topic appears as a plain-English discussion point without an outside source.

*Can I ask for a web search anyway?*
Yes. The skill's restriction on the web concerns Claude's own initiative, not yours. When you request a search, or give specific guidance on when and where to use one, Claude is told to search as you said and no wider. The results go in the chat unless you direct them elsewhere, and they are labeled as from the web and not from a vetted provider wherever they end up. A general line such as "use the web when it helps" is not treated as specific guidance.

*Does a search include my client's details?*
No. The skill says a search never carries a client's name, account, holding or anything else that identifies them.